**Writing a default branch for features that threads reject**

Error-handling code for Claude message threads (Messages API beta, header `message-threads-2026-08-12`) may know how to strip certain features from a request, yet meet a feature name it has never seen. The default for that case is to resend the request with no `thread` field. Known names leave a choice between removing the feature and giving up the thread. The name is read from `error.details.unsupported` when the response includes it, and the 400 that carries it has the `error_code` `thread_unsupported_request`.